**Troubleshooting: Claude Code display and assistive technology problems**

*Symptom: macOS Zoom or another screen magnifier does not follow the cursor.*
Set `CLAUDE_CODE_ACCESSIBILITY` to `1`. Claude Code then leaves the native terminal cursor visible and disables its inverted-text cursor indicator, which gives the magnifier a cursor position to track.

*Symptom: fullscreen mode shows stale or misplaced fragments of text.*
Set `CLAUDE_CODE_ALT_SCREEN_FULL_REPAINT` to `1`. In fullscreen rendering, this replaces incremental updates with a repaint of the entire screen on every frame. Claude Code already enables the behavior automatically for background sessions and agent view on Windows.

*Symptom: in screen reader mode (flat text, no decorative borders or animations), new output cuts off the startup confirmation line.*
Raise `CLAUDE_AX_STARTUP_QUIET_MS` above its default of `3000` milliseconds. It delays the first interface render, up to a cap of `600000` (10 minutes), while `0` removes the delay. Avoid typing during the announcement, because the first keystroke ends the hold. The variable requires Claude Code v2.1.217 or later.

*Symptom: in screen reader mode, lines appear with no pause after an upgrade.*
The wait before a new or changed line is written comes from `CLAUDE_AX_PREPARK_MS`, available from v2.1.233. Its default was `50` milliseconds before v2.1.287 and is now `0`. Set `50` to restore the earlier wait; Claude Code caps the value at `5000`.

*Symptom: either `CLAUDE_AX_` timing variable seems to do nothing.*
Check where it is defined, since Claude Code ignores both in project and local settings. Set it in the shell and confirm it:

```bash
export CLAUDE_AX_PREPARK_MS="50"
echo $CLAUDE_AX_PREPARK_MS
```